People using Samir's language-practice chat often fire off two or three short lines before the tutor answers. He has been wondering how to pass such a history to Claude, and whether he has to glue those lines together himself.

In the Claude Messages API, the history goes in the `messages` parameter of `POST /v1/messages`. It is an array of prior conversational turns, and each entry is an object with a `role` and `content`. The models are trained on alternating `user` and `assistant` turns, and consecutive turns of the same role in a request are combined into a single turn:

```json
[
  {"role": "user", "content": "Hola!"},
  {"role": "user", "content": "How do I say 'library'?"}
]
```

These two entries are treated as one `user` turn, so Samir needs no joining code. A single request is limited to 100,000 messages.